**`delta.citation`: append it, one at a time (Python)**

`delta.citation` is a single object, not a list. Every `citations_delta` in a Claude API stream carries one, and the client adds it to the `citations` list of the `text` content block currently being streamed. A block with several citations is therefore built from several deltas.

```python
# event: a parsed content_block_delta payload; block: the current text block
delta = event["delta"]
if delta["type"] == "citations_delta":
    block.setdefault("citations", []).append(delta["citation"])
```